Only the name of a product is required to get reward links for partner online stores from one shopping plugin for Claude. Price lookups, payment processing and the sale of goods all fall outside what it does, even though it is meant for use when shoppers ask about prices and savings. That plugin is Paybooc, listed in the Claude marketplace on claude.com.